`callable_agents` is described in the StockPilot workshop's `forecasting` skill as a research-preview feature, and delegation to the `forecaster` subagent depends on it. The skill gives a fallback for when it isn't available: the main agent computes the rolling mean inline and sets `confidence ≤ 0.55`. That low value causes the reorder-policy skill to escalate the decision to human review, so that no order is placed automatically on a number the agent couldn't validate.